**Three outputs compared: terminal, probe report and prefix diff**

Two Python scripts help diagnose preserved thinking, the Claude API check (on Claude Fable 5.1, Claude Mythos 5.1 and other supporting models) that a replayed `thinking` block still matches the conversation that produced it. `drop_block_probe.py` replays captured requests against `/v1/messages` and works with the first-party API only, not Amazon Bedrock or Google Cloud Vertex AI captures. `prefix_diff.py` compares consecutive request bodies. Between them they produce three outputs that differ in what they expose.

| Output | What it contains | Can it be shared? |
|---|---|---|
| Probe terminal | Full error text from the API | Errors may echo request values |
| Probe `--json` report | Request ids, statuses, entries, headers, digests, token counts, file names | Yes, after a search for any part of your key or token |
| `prefix_diff.py` output | Verdicts plus attribution lines | No |

The report can travel because message content is excluded from it, and because errors are rewritten before storage. A 400 raised by the conversation check is rebuilt from its fixed form: the block path, the fixed clause and the first-changed-message diagnostic. The server's own line is never stored. Errors of any other kind shrink to a type and a field path, as API validation messages are able to repeat values from the request.

The diff is useful for the same reason that it is sensitive. Its attribution lines quote changed content to show where an edit happened:

```text
messages[2] (user) content[1] (text) removed: {"text":"<reminder>Answer in one sentenc...
```

Whatever text sat at the changed position, including a user's words, can appear in such a line.